A backend developer named Ines joined a software company that uses Claude Enterprise. On her first day she ran this command in Claude Code:

```
/model
```

She saw an entry labeled "Role default" and asked a teammate where it came from, since she had never chosen anything.

It came from an admin. As announced in the Claude changelog on July 1, 2026, Enterprise admins can set the model that new conversations start with across chat, Cowork, and Claude Code, so that routine work doesn't default to the most expensive option. In Claude Code, the admin's choice shows up in `/model` as "Org default" or "Role default". It appears this way for anyone who hasn't picked a model themselves, which describes Ines on her first day.